Tomás manages a small meal-kit company with a new vegetarian plan coming out. He needs posts to announce it, paid ads to reach strangers, and a nudge to current subscribers who might upgrade. Each of these is work that Claude can delegate to Revnu, an AI growth agent, through the Revnu connector. The connector covers blog and social media posts, Google and Meta ad campaigns, and product launches. For people who already buy from a business, it covers follow-ups, retention and upsell, which means keeping customers and selling them more. Tomás's announcement, ads and subscriber messages all fit those categories. Anything to publish, post, launch or send goes first to his review queue, and he approves each item in the Revnu app inside Claude.